**Mailchimp planner and audience limits in outreach-composer**

According to the outreach-composer skill in Anthropic's small-business plugin, Mailchimp's campaign planner refuses single campaigns and produces only multi-channel plans combining email, SMS and social. Claude is therefore told to write a one-off email itself, in the owner's voice, and save it as content. It should not route a single message through the planner or report a refusal as a failure. The skill also says to treat the Mailchimp audience list as unavailable unless a call actually returns it, and to build the recipient list from the CRM or the owner's own file.